**Who controls retention of what Claude remembers?**

The developer decides how long Claude's saved files are kept, because those files live in client-side storage that the application manages. The feature that works this way is the memory tool, used through `/v1/messages` with the `memory` tool. All Claude models support it. It is eligible for zero data retention, with the exception that restrictions apply to Covered Models, and it is also eligible for HIPAA readiness.